Each Sunday, the maker of a tabletop-game campaign assistant hand-edits what the agent remembers. The same village appears under three entries, a character who left the story is still listed as present, and patterns from old play sessions never get written down. The assistant runs on Claude Managed Agents and keeps this knowledge in a memory store.

Dreams target that cleanup. A dream takes two inputs, an existing memory store and past session transcripts, and produces a reorganized output memory store. In the output, duplicates are merged, stale entries are replaced and new insights are surfaced.

Dreams for Claude Managed Agents became available on May 6, 2026 as a research preview. Trying them meant requesting access at https://claude.com/form/claude-managed-agents, and the dream endpoints were gated by a beta header of their own, `dreaming-2026-04-21`.